Having set up an encryption key in claude.ai at his last job, the developer of a trail-running training planner expects a result to pop up after he submits his Google Cloud KMS key in the Claude Console. He keeps waiting for a test that he has to start himself.

The two products check a customer-managed encryption key (CMEK) differently. On Claude Enterprise, clicking **Add** starts the check, which can take up to 30 seconds. On Claude Platform, verification is its own action: find the key in the **Encryption keys** list on the Data retention page and click **Verify** next to it.

**Connected** means the check passed, and he can move on to attaching the key to a workspace. **Connection failed** calls for troubleshooting. One cause is a key without the `anthropic-org-<ORGANIZATION_UUID>` label set to `true`.